**My old export passed one long date range and let pagination walk through it. Does that trick still work on `/v1/organizations/analytics/usage`?**

Pagination no longer stretches the range. The legacy Usage and Cost API accepted any dates and paged forward bucket by bucket, whereas the beta Usage and Cost Analytics API limits each request to 31 days. A longer export becomes a loop of separate requests, for example one per calendar month, each paged on its own.

The start date has two floors as well. `starting_at` must fall on or after January 1, 2026, and it must be within the last 456 days. Both conditions apply together, so whichever is later sets how far back the export can begin.